**`role: "system"` as the operator's voice in a conflict**

`role: "system"` marks a message in the Claude Messages API as coming from the operator, meaning the developer who runs the application, while `role: "user"` marks the end user. On models that support mid-conversation system messages, such as Claude Opus 5.6, a system instruction wins when it clashes with a user instruction. User turns still carry instructions that the model follows. The system role is for operator-level facts and limits that need to survive an end user's request to do something else.